During long refactoring sessions, a mobile developer retypes the same reminder about the team's package manager each time Claude Code compacts the conversation. She wants it added automatically at that moment, and not on every launch.

A `SessionStart` hook in Claude Code does this. Hooks are shell commands run at lifecycle events, and the `matcher` field narrows when they fire. For `SessionStart` it filters on how the session started: `startup`, `resume`, `clear`, `compact` or `fork`. Plain-text stdout from a `SessionStart` hook that exits 0 is added to Claude's context.

```json
{
  "hooks": {
    "SessionStart": [
      {
        "matcher": "compact",
        "hooks": [
          { "type": "command", "command": "echo 'Reminder: this project uses pnpm.'" }
        ]
      }
    ]
  }
}
```

Two neighbouring events use other values. `SessionEnd` matches on why the session ended (`clear`, `resume`, `logout`, `prompt_input_exit`, `other`), and `Setup` on which CLI flag triggered setup (`init`, `maintenance`).